**A result parser that breaks after a refactor**

Tomás wrote a parser for tool results in his TypeScript Agent SDK build bot. It worked while he handled calls one at a time. After he moved to handling a whole group of calls at once, the properties that the parser expects were no longer where it looked.

The cause is a difference between two hook inputs, the objects that the SDK passes to event callbacks. In `PostToolUseHookInput`, `tool_response` is a structured `Output` object. In the `PostToolBatch` hook, which fires once after all calls in a batch resolve, each `PostToolBatchToolCall` has a `tool_response` that carries the serialized `tool_result` content, and its shape differs.

```typescript
type PostToolBatchToolCall = {
  tool_name: string;
  tool_input: unknown;
  tool_use_id: string;
  tool_response?: unknown;
};
```

Tomás keeps his structured parser on `PostToolUse` and writes separate handling for the batch value, which can also be absent.